**The Vanta plugin for Claude: what it connects and what it does**

The Vanta plugin is an entry in the Claude plugin marketplace on claude.com. Its job is to link Claude with Vanta's security and compliance platform, and it makes that link through the Vanta MCP server, the server that sits between Claude and Vanta in this integration.

Three abilities head the plugin's listing. A user can list the compliance tests that are failing, get remediation context specific to a given test, and fix failing tests by changing code. All three happen directly from a Claude session.

The listing describes the plugin as bringing a team's trust program into Claude. In practice, a person can ask Claude about the state of their compliance, work out which tests need attention, and draft infrastructure fixes without leaving the place where they already work.

The plugin's listing is explicit about how the two systems divide their roles. Vanta remains the source of truth, while Claude acts as an orchestrator for security and compliance workflows. Read together with the abilities above, the arrangement is that Claude coordinates the work of reviewing and fixing failing tests, and Vanta stays the authoritative system for compliance.